**Bulk-deleting projects and files, `anthropic-ratelimit-requests-remaining` looked healthy beforehand, still got a 429. Are deletes metered separately?**

Some are. The Compliance API keeps a separate delete budget for each parent organization, and a project or file delete in the new projects experience can exhaust it. When that happens, the response is a 429, even though the shared limit of 600 requests per minute across `/v1/compliance/*` is a different budget and may have room left.

The delete budget belongs to the parent organization rather than to your particular job or key. Treat the response as a rate-limit 429: wait the number of seconds in the `retry-after` header and send the delete again. If the header is missing, back off exponentially from 1 second, doubling up to 60 seconds.